**Debugging one subagent in a Claude Managed Agents session**

When a subagent in a Claude Managed Agents (beta) multiagent session returns an unexpected report, the primary thread may not explain it. That stream gets the critical events by proxy, such as the start and end of work and blocking permission requests, but not a subagent's full activity. The reasoning and tool calls live in the agent's session thread, whose events you can either list or stream. For streaming, connect to the thread's own endpoint, `/v1/sessions/{session_id}/threads/{thread_id}/stream`.